Compare `sesn_local_01…` with `sesn_01…`: the first has the word `local` right after its prefix, and the second doesn't. A self-hosted Claude Managed Agents server creates IDs of the first kind unless it is configured otherwise, and the hosted service creates the second kind. The extra word comes from `server.id_marker`, whose default is `local` and whose environment variable is `CMA_SERVER__ID_MARKER`. Giving it the value `none` makes a self-hosted server create IDs that match the hosted form.